A logician who has supervised many students knows how a proof changes when a middleman retells it. He asks whether a coordinating agent might reword workers' arguments before they reach the one who evaluates them.

The siege skill of Anthropic's math-proof plugin for Claude Code forbids that. Its orchestrating session, the Claude session that runs the protocol, is told not to read the workers' answer files itself. It uses the shell command `test -s` only to see whether an answer file exists, and the bookkeeping script decides whether that answer is finished. The session also must not summarize mathematics in its own words anywhere a judge, the subagent that assesses answers, will read it. The rule is stated as "pass files, not paraphrases", which leaves the judge reading what the workers actually wrote.